Kwame is building a small display for a farm shop and wants to pull the temperature and wind for the next few periods from the Ruby weather server in the Model Context Protocol (MCP) tutorial. His first attempt cuts up the forecast sentences with string matching.

The `get_forecast` tool already supplies those values as fields. Its structured content, the JSON meant for applications, holds `latitude`, `longitude` and a `periods` list with at most the next five periods. Every entry has `name`, `temperature`, `temperature_unit`, `wind_speed`, `wind_direction` and `detailed_forecast`.

The text content is the version for the model to read. It lays out each period as a name followed by `Temperature:`, `Wind:` and `Forecast:` lines, and joins the periods with `"\n---\n"`. Kwame's display can read `temperature` and `wind_speed` from each `periods` entry and leave the text alone.